Eight months into a genomics project, a doctoral candidate realizes he has not opened his planning files since the proposal, and he wonders which ones he was supposed to keep using and when. Skill 8 (Integration and Synthesis) of the scientific-problem-selection skill, part of the Bio-Research plugin in anthropics/knowledge-work-plugins, calls these the Living Documents and gives each its own trigger. The decision tree is updated regularly. The risk assessment is reviewed quarterly. The adversity playbook is consulted in a crisis. The parameter strategy is revisited if he is stuck. The grouping follows Skill 8's principle that the plan is living and evolves. If his experiments have stalled, the parameter strategy is the one to reopen, and after eight months his risk assessment is overdue for its quarterly review.